Regular expressions keep multiplying in a Python script at a surveying firm. The script checks Claude security settings against the firm's chosen values by picking apart strings such as "Off" and "example.com".

Those strings are meant for people. In Security posture results from the Claude Compliance API, `current_value` and `desired_state` are English display text whose wording can change. For comparisons, use `setting_name`, which is the `name` of the entry that the control reads in the same organization's effective settings. Below, `posture` is the parsed response and `settings_by_name` is a dictionary that the script builds from those effective settings, keyed by `name`:

```python
for control in posture["controls"]:
    name = control["setting_name"]
    if name is None:
        continue
    entry = settings_by_name.get(name)
    if entry is None:
        continue
```

The script skips a `null` name and an empty lookup. Two controls can share one `setting_name`, so results should be stored under the control's `id`.